**How do I get credentials to a subagent's MCP server? I can't find where to attach a vault per agent.**

Vault credentials in a Claude Managed Agents (beta) multiagent session belong to the session. The `vault_ids` you pass when creating the session apply to every thread, meaning the lead agent's thread and each subagent's. In Python:

```python
session = client.beta.sessions.create(
    agent=lead_agent.id,
    environment_id=environment.id,
    vault_ids=[vault.id],
)
```

To work out what the vaults must hold, go through all the agents involved, including subagents, and include a vault credential for every MCP server any of them uses. Server declarations have a different scope: each agent definition declares its own MCP servers, while the credentials for them arrive through the session.